**scVI training settings for large datasets**

scVI, the unsupervised model for integrating single-cell RNA-seq data, gets adjusted training settings in the scvi-tools skill of Anthropic's bio-research plugin when a dataset has more than 100k cells. The skill's scRNA-seq integration reference suggests `max_epochs=100` because fewer epochs are needed, `batch_size=256` for larger batches, `train_size=0.9` for less validation data, and `early_stopping=True`.

```python
model.train(
    max_epochs=100,      # Fewer epochs needed
    batch_size=256,      # Larger batches
    train_size=0.9,      # Less validation
    early_stopping=True
)
```